An organization administrator can ask Claude's Slack app to join a public Slack channel. The join is recorded in the Compliance API activity feed, `GET /v1/compliance/activities`, with the channel in `slack_channel_id` and a `slack_team_id` alongside it. The entry's type is `ccr_slack_channel_joined`, shown here in an excerpt:

```json
{
  "type": "ccr_slack_channel_joined",
  "slack_channel_id": "C01ABC..."
}
```